`anthropic-efs-purge` is the source identity (the `sts:SourceIdentity` value that names a session's purpose) required by the `-media-erasure` role in Anthropic's Enterprise Frontier Safeguards (EFS) CloudFormation template for a customer-held Amazon S3 bucket. It does not echo the role's name. Three other roles do follow their suffix: ingest takes `anthropic-efs-ingest`, read takes `anthropic-efs-read`, and verify takes `anthropic-efs-verify`. The `-maintenance` role differs in another way by accepting four values: `anthropic-efs-maint-manifest`, `anthropic-efs-maint-rewrite`, `anthropic-efs-maint-reclaim` and `anthropic-efs-maint-backstop`.